**I'm new to Verity by Codacy. How does it get set up in my project, and what will it ask me?**

Setup is handled by `init`, one of the components of the Verity by Codacy plugin in the Claude marketplace. It asks its setup questions within the session, signs in, and then runs the install. The questions cover two topics. One is signing in. The other is what Verity calls the Standard, and for that you have two options: use your team's Standard, or write project rules from a repo profile. Expect to answer those questions in the session before the install runs.